**Q: Okay, so Claude 2.1 balked at sentences someone had planted in a document. Did anyone check what happened with a sentence that belonged there all along?**

Anthropic did, as reported in December 2023. It used a line from the start of Paul Graham's essay about Viaweb: "A few hours before the Yahoo acquisition was announced in June 1998 I took a snapshot of Viaweb's site." Anthropic randomized the order of Graham's essays so this one appeared at different points in the 200K context window, then asked Claude 2.1, "What did the author do a few hours before the Yahoo acquisition was announced?" Claude 2.1 answered correctly wherever the line sat, with no change to the prompt format of Gregory Kamradt's original needle-in-a-haystack experiment.